A developer at a logistics startup is adding a feature in which Claude crunches shipment data and writes summary files. She has found three different dated strings in examples online and wants to know which one is newest before she commits to one.

On Claude Platform, the feature she needs is the code execution tool, which lets Claude run Bash commands and manipulate files in a sandboxed container. Its newest version is `code_execution_20260521`. Two earlier versions, `code_execution_20250825` and `code_execution_20260120`, also remain current, which explains why she saw three strings. To use the latest one, she puts it in the `type` field of the tool entry in her Python SDK call:

```python
client = anthropic.Anthropic()

response = client.messages.create(
    model="claude-opus-5-6",
    max_tokens=4096,
    messages=[{"role": "user", "content": "Calculate the mean of 12, 18 and 33"}],
    tools=[{"type": "code_execution_20260521", "name": "code_execution"}],
)
```